**I've created the Claude app in Entra. What goes into the SAML fields?**

Open the application in Microsoft Entra ID and click **Single sign-on → SAML**. In **Basic SAML Configuration**, fill in three values:

- **Identifier (Entity ID):** copy it from the WorkOS setup flow.
- **Reply URL (ACS URL):** copy it from the WorkOS setup flow too.
- **Sign-on URL:** https://claude.ai/login

The WorkOS setup flow is the SSO wizard in Claude's Identity and access settings, at claude.ai/admin-settings/identity for Team and Enterprise plans or platform.claude.com/settings/identity for Console organizations.